**Compaction, clearing and memory compose in the Claude API**

Compaction, tool-result clearing and memory are three context-engineering features of the Claude API that compose rather than compete. Compaction summarizes the conversation and clearing drops old tool results, so both manage what sits inside the current context window. The memory tool moves information out of the window into external storage, where it survives across sessions. Because they target different slices of the context problem, they can be layered in a single agent. Which ones to enable depends on the parts of the problem that your workload actually hits.